**Running a Bedrock agent's tools on your own machine**

Tools don't have to run in your AWS account when you use the Claude Managed Agents beta on Amazon Bedrock; your own machine can serve as the sandbox. The choice is made at session creation through `environment_id`, which Java calls `environmentId`, PHP calls `environmentID`, and C# and Go call `EnvironmentID`. The field takes an Amazon Resource Name (ARN). For your own machine, the value to give it is your Amazon Bedrock project's self-hosted environment ARN.